A volunteer coordinator at a food bank keeps a roster in Claude Sheets, the beta spreadsheet built into Claude on Pro, Max, Ultra, Team, and Enterprise plans. He wants one cell per volunteer where he can pick several weekdays from a list, such as Monday and Thursday together, and he can't find the setting.

The setting doesn't exist yet. Multi-select dropdowns, meaning lists that allow more than one choice in a cell, are not available yet in Claude Sheets. Ordinary dropdowns are available, and so are checkboxes.

For his roster, he can give each weekday its own column of checkboxes. He right-clicks a cell, selects "Insert," then selects "Checkbox." He can also ask Claude to add the checkboxes. For a field that needs a single answer, such as a preferred location, "Insert" followed by "Dropdown" fits.